**A newly added integration cannot connect**

An administrator gives developers access to the agency's issue tracker from their terminal coding sessions. Ordinary prompts work, yet calls to the tracker fail on workstations behind a strict proxy. She had assumed the traffic would follow the same route as model requests.

On Claude for Government, the standalone Claude Code command-line tool reaches connectors from the user's device. For each connector that an administrator applies to **Claude Code** on the **Connectors** card, the device must be able to reach that connector's address. When the connector uses OAuth, the device must also reach the connector's sign-in service.

She lists every connector applied to **Claude Code**, notes which ones use OAuth, and has the proxy team allow those addresses from developer workstations. These entries are in addition to the Claude for Government gateway address.